**Import from Claude (third-party): Cowork's notes**

The import from Claude (third-party) gained Cowork's notes in Claude Desktop v4.4212.0 (2026-10-29). Settings > Import shows the notes that Cowork kept there and can add them to the user's Claude memory. Conditions apply: device management must have turned the import on, no HIPAA restriction may apply, and adding the notes to memory works only where memory import is available.